**Q: The browser came back to my redirect URI without an error. Is that enough to call my Sign in with Claude flow working?**

Look for two specific signs. Run the sign-in as one of the OAuth app's test users, since a new app in testing accepts nobody else; the person who created it already counts as one.

First, the approval page that Claude shows during sign-in should display your app's name. Second, the token response should contain an `id_token`. With both in place, the test passed, and the next step is publishing the app so that any Claude user can sign in once it's approved. Sign in with Claude is a beta service, so endpoints, parameters, and behavior can change while the beta lasts.